# Decision Guide: Dispatching Reads in the alts-brief Skill

The alts-brief skill in Anthropic's Claude for Financial Advisors plugin gathers data through "reads", which are `claude-for-financial-advisors:source-extract` subagent dispatches, one per platform. Five go out every time: iCapital, Addepar, CAIS, Orion Connect and Envestnet. The skill tells Claude how to handle the situations below.

**If a platform's tools appear in Claude's own tool list,** every name goes into the dispatch in full, exactly as written. A read calls only the tools it is named, so a guessed prefix or the platform's name will not do.

**If they are not listed,** Claude runs a `ToolSearch` by the platform's own name and passes along what it finds.

**If no tools are found at all,** the dispatch states that and is sent anyway, with the household identity, the one system to query, the field schema and the time window.

**If tools turn up for more than one liquid-book platform,** their Step 2 (liquid book) reads wait until the advisor says which platform is the book of record. All remaining reads still leave in the first message.

**If the advisor asks for a further alts platform to be read,** it receives its own dispatch in the same message with Step 1's alts-book schema, and the brief's Sources line names it.

**If a platform is queried through its own assistant,** that question is a read. The platform may keep the question in the advisor's history, and that is never grounds to leave it unread.

**If the client's name needs checking,** Claude does not call platform tools directly, because that too is a read and reads are dispatched. When no read matches the name (nothing connected or nothing found), the brief says the name and grain, meaning the level of entity, are as the advisor gave them.